Stopwatch code surrounds every Claude call in a PHP ferry-timetable assistant: note the time, send the request, note the time again, write a log line. The developer would rather see these calls in the monitoring platform that the team uses for everything else.

The Anthropic PHP SDK supports OpenTelemetry tracing for this purpose. In tracing, a span is the record of one operation. The SDK emits a span for each request that it sends, so calls such as `$client->messages->create(...)` are covered without wrapping them one by one.

One condition applies: the application must register an OpenTelemetry tracer provider. Spans are emitted when that provider is in place, so a missing registration is the first thing to check if none appear. Sending the spans on to an observability platform is a further setup step, covered in Anthropic's guide "Set up OpenTelemetry with the Anthropic SDK".